**What Anthropic receives from relayed GitHub traffic**

Relayed GitHub traffic is the set of GitHub requests a Claude Tag self-hosted Agent Proxy (public beta) sends to Anthropic for a session using Anthropic-managed git, where Anthropic makes the requests. Anthropic receives cookies, tokens in the query string, each request's body, and GitHub's response. The proxy removes `Authorization`, `Proxy-Authorization`, and the headers you set it to remove, but not values in a query string or body. A token a tool sends to GitHub in `Authorization` therefore isn't used; the request runs on the session's Anthropic-managed git access.